**Q: I've allowed Monitor in Claude Code, so its WebSocket watch should never prompt me. Why am I getting a prompt anyway?**

An allow on Monitor stopped being enough in one situation. Claude Code 2.1.319 (November 6, 2026) changed Monitor's WebSocket watch to follow a permission rule that applies to every Bash command.

The result depends on the kind of rule. With a deny rule on every Bash command, the WebSocket watch is refused. With an ask rule on every Bash command, you are prompted, and three things no longer skip that prompt: an allow on Monitor, bypass mode and auto mode.

Look through your permission rules for one that covers all Bash commands. An ask rule of that kind would explain the prompt you see.